Two subsidiaries of a garden-equipment maker sit behind the same decrypting proxy, and each is linking a parts catalog to Claude with an MCP tunnel in Claude Enterprise. One uses a setup token, whose holder can add or revoke a certificate authority (CA) on the tunnel. The other supplies its own certificates and has no setup token. They expect identical build lists.

Their lists differ on `tunnel-gateway`, the image that runs the setup component and `mcp-proxy`, the stack's own proxy. The subsidiary with the setup token must add the forward proxy's CA to `tunnel-gateway`, whether the tunnel client is exempt or all connections are inspected. The subsidiary with its own certificates leaves `tunnel-gateway` as published under either choice.

Neither should add the CA just to match the other. An image that trusts it lets the forward proxy read tokens, so only images required by the inspection choice get built.